The list of scheduled tasks in a Cowork project reports run status when an organization deploys Claude Desktop with its own model provider. For a one-time task, it says whether the run failed, is still running or waits for the user. With the project coordinator turned on, it gives the same status for the last run of a repeating task that is on. Removing a folder from the project also stops scheduled tasks that Claude set up there from using it, except when it was the task's first folder, which the scheduled task keeps using.